Twelve tools make up the toolset of a memory plugin for AI agents in the Claude marketplace on claude.com. Five of them are `memory_write`, `memory_read`, `memory_list_recent`, `memory_feedback` and `memory_stats`. Two more are `memory_delete` and `memory_delete_domain`. Four mention rooms in their names: `memory_create_room`, `memory_invite_to_room`, `memory_join_room` and `memory_list_rooms`. The twelfth is `vault_list`. All of them belong to MCP Memory, which is made by Mnemoverse.